# Standardizing interception of MCP context operations

How should context operations in the Model Context Protocol (MCP) be intercepted, validated, and transformed? Standardizing the answer is the focus of a working group led by Sambhav Kothari, Peder Holdgaard Pedersen, Kurt Degiorgio, Uk-Jae Jeong, and Ola Hungerford. The group, which does not yet have a Discord channel listed, is named Interceptors.